**Derivation: when prompt caching pays off on Claude Mythos 5.2**

Prompt caching charges one rate to write prompt content to a cache and another to read it back. For Claude Mythos 5.2 (verified organizations only), the rates per million tokens (MTok) are:

| Item | Price |
| :-- | :-- |
| Base input | $8 |
| Output | $40 |
| 5m cache write | $10 |
| 1h cache write | $16 |
| Cache read | $0.20 |

Take a 200,000-token prefix sent N times, and assume that every request after the first reads it from the cache.

- Uncached: 0.2 × $8 × N = $1.60N
- 5m cache: 0.2 × $10 + 0.2 × $0.20 × (N − 1) = $2.00 + $0.04(N − 1)
- 1h cache: $3.20 + $0.04(N − 1)

At N = 1 both caches lose, since a write costs more than ordinary input. At N = 2 the 5m cache costs $2.04 against $3.20 and wins, while the 1h cache costs $3.24 and narrowly loses. At N = 3 the 1h cache costs $3.28 against $4.80.

The read term must be recomputed per model. It is 2.5% of base input on Claude Mythos 5.2, Claude Fable 5.2, Claude Mythos 5.1 and Claude Fable 5.1. It is 5% on Claude Opus 5.6, Opus 5.5, Sonnet 5.6 and Sonnet 5.5, and the standard rate elsewhere is 10%.

The Batch API offers a separate saving on Claude Mythos 5.2: 50% off input and output, which brings the base rates to $4 and $20 per MTok.